The tax-season-organizer skill's year-end 1099 example, included in Anthropic's Small Business plugin and set in tax year 2024, tests the USD 600 threshold against a contractor's combined total across payment sources rather than against each source separately. The sample contractor Bob Nguyen received USD 550 recorded in QuickBooks and USD 480 through PayPal. Neither amount reaches USD 600 alone, but together they make USD 1,030, so he is flagged as requiring a 1099-NEC, the form that the example uses for contractors paid for services.